**`/v1/messages/count_tokens` and threshold compaction**

The Claude API's token counting endpoint, `/v1/messages/count_tokens`, respects compaction that has already happened. Threshold compaction (beta header `compact-2026-01-12`) is the feature that summarizes older context into a `compaction` block once input tokens reach a trigger. When a prompt sent for counting contains such blocks, the endpoint applies them before it reports a number. It never starts a new compaction of its own. The result is the effective token count of the conversation after its previous compactions.